Fare rules for a bike-share service fit in a few sentences that the backend assembles on each request. Riders should see which sentence supports an answer, while the note about which city and season the rules cover should inform Claude without being quoted as evidence.

An inline plain text `document` block with the Claude API's citations feature handles both needs. The rules go in `data`, inside a `source` whose type is `text`, so nothing is uploaded:

```json
{
  "type": "document",
  "source": {
    "type": "text",
    "media_type": "text/plain",
    "data": "The first 30 minutes are free. E-bikes cost extra."
  },
  "title": "Fare rules",
  "context": "Applies to the downtown network, summer season",
  "citations": {"enabled": true}
}
```

Both `title` and `context` are optional. They are passed to the model, but citations draw only on the text in `data`, which the API chunks into sentences.